A platform engineer at a game studio has timed the problem: on the toughest tasks, Claude thinks for about 20 minutes before producing output, and Claude Code gives up well before then. Traffic goes through a Claude apps gateway whose upstream is not `provider: anthropic`.

He can size `CLAUDE_STREAM_IDLE_TIMEOUT_MS`, Claude Code's stream idle timeout, with one rule. A stream that carries only pings during thinking survives about 7.5 minutes longer than the value.

| Value | Time on pings alone |
| - | - |
| `300000`, the default | About 12.5 minutes |
| `900000` | About 22.5 minutes |
| `1800000` | About 37.5 minutes |

A 20-minute pause outlasts the default but fits within `900000`, and `1800000` leaves more room. He sets the chosen value in a gateway policy. These times differ when `provider: anthropic` is the model's only upstream.